**`claude plugin install` with `--marketplace`**

```bash
claude plugin install deploy-helper --marketplace your-org/plugins
```

This is the shell form of Claude Code's combined add-and-install command. It runs without starting a Claude Code session, adds the marketplace (plugin catalog) at `your-org/plugins`, and installs the `deploy-helper` plugin from it. The marketplace is added with no confirmation step. Claude Code v2.1.292 or later is required for this form.